`model: opus`, `model: sonnet` and `model: haiku` are values that a Claude Code skill or command can give to name a model family. Claude Code 2.1.354 changed how they resolve on Amazon Bedrock, Google Cloud's Agent Platform and Microsoft Foundry: the skill or command now uses the session's version of that family. A skill that contains the line below uses the session's Opus version on those three providers.

```
model: opus
```